# The `claude_code.hook_plugin_metrics` event

`claude_code.hook_plugin_metrics` is one of the OpenTelemetry events Claude Code exports to an organization's own backend after an exporter is configured. It answers the question of what a plugin's hooks report. Its scope is narrow: Claude Code emits it only for hooks that belong to plugins from the official marketplace, so hooks in any other plugin do not produce this event.